Block's dual-approval layer is the requirement that two humans approve a deploy. As Bradley Axen, Head of AI Capabilities at Block, described it to Anthropic in October 2026, AI agents are allowed to make code changes, but each change first has to pass Block's security checks, and then two people have to approve the deploy. Axen said this layer "makes it impossible for an LLM to push those kinds of changes on its own."